Cloning a large repository takes a few minutes for the agent that maintains a genealogy site's family-tree renderer, and the team's ingress cuts off any request that stays quiet for 60 seconds. The ingress also buffers and caches responses, as it does for the site's photo pages.

Those settings don't suit the self-hosted Claude Managed Agents server on Kubernetes. A load balancer or ingress in front of the `cma-server` Service needs two read timeouts rather than one. The default read timeout is 2 minutes. Git requests get 10 minutes, applied to paths that match this pattern:

```
^/cma-[a-z]+/git/
```

The team therefore adds a separate rule for that pattern and sets 2 minutes everywhere else. Buffering and caching have to go as well: the ingress must pass responses through unbuffered, and it must never cache a response from the server.